Hotel housekeeping software is being ported from Go to C#, with a Java reporting service alongside. Each service keeps its Google Cloud project and Claude workspace in its own settings store, and the developer wants those values to apply whatever the machine's environment says. Her line-by-line port trips over a single letter's case.

The beta SDK clients for Claude Models on Google Cloud (Anthropic managed) let values set in code win over `ANTHROPIC_GOOGLE_CLOUD_PROJECT` and `ANTHROPIC_GOOGLE_CLOUD_WORKSPACE_ID`. The names vary slightly among her three languages:

- Go uses `Project` and `WorkspaceID`, with a capital `D` at the end.
- C# uses `Project` and `WorkspaceId`, set on `GoogleCloudClientOptions`.
- Java calls `.project()` and `.workspaceId()` on `GoogleCloudBackend.builder().fromEnv()`.

In the C# port, `WorkspaceID` becomes `WorkspaceId`. The value itself is the workspace ID that starts with `wrkspc_`.